**Reading a `file_upload` `tool_use` block**

`file_upload` calls from the Claude API's browser use tool arrive as `tool_use` blocks marked `"toolset_name": "browser"`. The member is disabled by default, so it must first be enabled in `configs`.

```json
{
  "type": "tool_use",
  "id": "toolu_01N7gVzFEfZjLjgsYwnrPgrF",
  "name": "file_upload",
  "toolset_name": "browser",
  "input": {
    "target": { "type": "ref", "ref": "ref_12" },
    "paths": ["/home/user/uploads/summary.pdf"],
    "tab_id": "tab-2"
  }
}
```

Here `target` names the file-input element, `paths` lists the file and `tab_id` picks the tab. Only an element reference is valid as `target`; a coordinate is not, since the call depends on the element's identity.